An easy question and a hard one can both trigger reasoning at the opening of an assistant turn on Claude Haiku 4.5. That is expected when a Messages API request sets a thinking budget, because thinking then occurs on every turn regardless of difficulty. The behavior belongs to extended thinking, the deprecated `budget_tokens` mode. It brings no special rules for billing, signatures, summaries, or thinking blocks, which match thinking in general.